The `document` block in the Claude API, the content block that carries a document in a Messages API request, does not support every file type. Two examples of unsupported formats are .docx and .xlsx. To have Claude work with such a file, convert it to plain text first, then include the resulting content directly in the message content.